The default workspace in a Claude Platform organization has a `wrkspc_` ID like any other workspace. When such an ID turns up in the `anthropic-workspace-id` header of a Claude API response, the workspace's name settles whether it is the default one, which is returned with `"name": "Default"`. The lookup that returns this name uses an Admin API key, and the endpoint to call with the ID is Get Workspace.